After a search turns up promising people and companies, a salesperson needs a way to keep and sort them. In Apollo's terms, a saved person becomes a contact and a saved company becomes an account, and both can be organized in lists. Claude users do this saving and organizing with the Apollo.io connector, which links Claude to the Apollo B2B sales platform.